A `status.type` of `paused` on a self-hosted Claude Managed Agents server reflects only the server's records about the agent's own sessions. Some work can go on regardless, so inspect which containers or pods are still running. Three situations let a sandbox outlast `paused`: its session is terminated, archived, or deleted; its worker lost contact with the server; or someone force-stopped its work item, which code inside the sandbox is able to do.